**Honest question from someone designing their first MCP server: why three primitives? Aren't they all just there to help the model?**

Only one of the three is aimed at the model. Each Model Context Protocol (MCP) primitive serves a different part of your application ecosystem. Tools serve the model: they are functions that Claude calls to accomplish tasks. Resources serve your app: they supply data that your code fetches, typically for the interface or to add context to a conversation. Prompts serve your users: they are predefined workflows that people trigger on demand. In each case the part being served is also the part in control, so Claude decides on tools, the application decides on resources, and the user decides on prompts.